Anthropic's finance plugin contains the `audit-support` skill, whose table of relevant assertions by account type ends with equity and financial close/reporting. For equity, the key assertions are completeness, accuracy and presentation. For financial close/reporting, they are presentation, accuracy and completeness. The table serves SOX 404 scoping, in which management identifies significant accounts and the assertions relevant to each.